**The asset inventory stage of the canva-creator skill**

The canva-creator skill in Anthropic's small-business plugin turns an approved content brief into a campaign. Its second stage, the asset inventory, covers only the calendar rows marked `Canva (social)`. Email rows skip it entirely. For each social row, the skill instructs Claude to build a manifest that sets what the Canva template needs against what is already available.

The work starts with image slots, the places in a template where a photo goes. Claude is told to list each slot by its own name, such as `Header_Image`, `Product1_Image` or `Product2_Image`, and never to lump them together as "product images." The skill notes that a square Instagram post usually has 1-2 image slots, while carousels and product grids can have 5+.

The inventory of assets comes next. It includes text from the brief (product names, offer copy, taglines, pricing), product image URLs read from the connected storefront during pre-flight, photos already uploaded to Canva or stored on the owner's disk, and, on Canva Enterprise, brand kit colors and fonts. Any price that appears in a caption has to come from the brief or from the value the storefront returned, never from memory.

Slots and assets meet in a gap table that has one row per slot per design, with columns for date, slot name, slot kind, available asset and status. When a template has more image slots than the brief has photos, generation waits until the owner decides how to fill them, because empty slots produce designs full of Canva's default landscape placeholders.

The stage ends when the owner sees the completed table, with every slot resolved and every image `asset.id` confirmed. That review is the last stop before Canva generation calls.